**Hi all, hardware person here, so forgive the basics. Our sensors dump readings in a binary format, and a coworker says I have to encode everything as text before Claude Managed Agents will accept it. True?**

Your coworker is mistaken. A session in Claude Managed Agents (beta) accepts binary files as mounted resources, the same way it accepts CSV or source code. Mounting means placing a copy of an uploaded file in the sandbox where the agent works.

Once the file is there, the agent can process it with appropriate tools, so the practical question is which tool reads your sensor format. The mounted copy is read-only: a decoded or converted version has to be written to a new path in the sandbox.